"Just make it faster" is the only brief a contractor receives for a pet-adoption matching chat that runs on the Claude API. The shelter names no priority, and the candidate fixes range from streaming to a different model.

With no order set, latency levers are tested by what they risk. Request and display settings come first: caching, streaming and thinking display aim to shorten the wait, or the part of it anyone sees, without changing what the model can do. Loop and output changes follow, covering input tokens, the agent loop and output tokens; these alter what the model sees or writes. Tradeoffs come last. Fast mode, effort, model choice, thinking off and limits on the longest task exchange dollars, capability or answers for seconds.

The contractor therefore tries streaming well before a model swap and runs the eval at each stage, because no kind skips it.